A document controller tidying up a report notices a sentence printed next to one date on every run. It looks like clutter, and she thinks that anyone could fill in a missing date later anyway.

The sentence is deliberate. The `supplier-escape-to-alternate-source` skill in the Claude for Manufacturing plugin uses three timestamps, and it says that the middle one, `determination_made_at`, is the one that gets dropped and the only one that cannot be reconstructed afterwards. `root-cause-capa` writes it when the supplier-caused flag is raised, between `escape_detected_at` and `rfq_issued_at`. The skill tells Claude to state the warning beside the stamp on every run: "determination_made_at — the middle of the three; this cannot be reconstructed afterwards." Its reason matches her own assumption: a stamp with no such line is the one that a later reader assumes could be backfilled.